**Nonconformance and the cited requirement in Claude for Manufacturing**

A nonconformance report (NCR) records that something failed to meet what was required of it. The `ncr-writeup` skill in Anthropic's Claude for Manufacturing plugin takes that definition literally: a nonconformance is always against a specific requirement and never just "it looked wrong." A record with no cited requirement therefore does not count as an NCR at all. The rule reaches beyond one skill, because the plugin's `root-cause-capa` skill blocks when it is handed such a record and points back to the requirement-citation reference, `requirement-citation.md`, that belongs to `ncr-writeup`.

That reference calls the missing citation the single most common way a nonconformance record is written badly. It argues that strictness pays off because the citation is what a quality manager reads before anything else.

To qualify as a requirement, something has to pass three tests: it is stated, it is measurable, and it can be located in a document. The skill recognizes four origins, listed roughly by how often each turns out to be the right one:

1. Customer drawing
2. Internal specification
3. Standard clause
4. Customer purchase-order requirement

Whichever origin applies, the citation has the same four parts: the document, the locator inside it, the characteristic, and the stated value. The locator is the pointer to the exact place in the document, such as a page or a clause number. The skill regards a citation without one as unusable, since a note like "it's on the drawing somewhere" forces the next person to go back and do the work again.